**Q: How should my integration check that a Smart Embed event really came from Zoom?**

Validate the event's origin. The Smart Embed Event Contract, a reference file in the phone skill of the partner-built Zoom plugin for Claude, puts this check first in its security and resilience practices and writes the condition as:

```
event.origin === https://applications.zoom.us
```

The field to inspect is `event.origin`, and the value to match is `https://applications.zoom.us`. The comparison is an equality test using `===`, so the origin has to equal that address rather than merely contain or resemble it. An event whose origin is anything else does not pass the validation that the contract describes.